**Giving an existing skill a new version**

After revising a skill, a developer on Claude Platform can record the revision as another version of the same skill. The request is a `POST` to `/v1/skills/{skill_id}/versions`, and the Claude Skills API calls it CreateVersion. To confirm which versions now belong to that skill, a `GET` on the identical path returns them; this second operation is ListVersions. The Skills API is past its beta stage, so neither request includes an `anthropic-beta` header.